**Code review notes: one fallback policy across two SDK languages on Claude Platform**

A pull request adds client-side fallback to two services that call the Claude API through SDKs in different programming languages. Client-side fallback is SDK middleware that retries a refused request. The reviewer left four comments.

**1. Copied configuration.** "The middleware setup in the second service is a line-by-line translation of the first. The middleware has names and options in each SDK, and it differs by language. Please confirm both against the SDK that each service uses."

**2. Retry assumptions.** "The comments here describe when a retry happens from memory of our own retry helper. The fallback middleware has its own retry rules, and the comments should describe those."

**3. The replacement model.** "A fallback model is the model that takes over the refused request. Anthropic specifies which models can take over and what to change in the request when they do. The pull request names a model without showing that either point was checked."

**4. Speed.** "One service uses fast mode. Claude Platform has rules for which speed a fallback attempt runs at, and what to set is given for each way of falling back. State the speed we expect for the fallback attempt and the setting that applies to client-side fallback."

The author asked whether middleware was the only option. The reviewer answered that Claude Platform also offers server-side fallback, which is configured through the `fallbacks` request field, while client-side fallback lives in SDK middleware. Moving to server-side fallback would mean revisiting the fast mode comment, since the settings are specified per way of falling back.